An adapter written on the assumption that instructions belong in exactly one place may relocate any operator message it finds mid-conversation. On Claude models with preserved thinking, that relocation invalidates the thinking already accumulated, so the request fails the Claude API's prefix check (the test that earlier context is unchanged) and can get a 400 error. The pattern to avoid is hoisting a `role: "system"` message, which supported models accept within `messages`, into the top-level `system` field.